Inside a Ruby bike-rental kiosk sits a buffer class that collects pieces of JSON from a Claude stream, joins them and parses the result, all to learn which bike and dates Claude passed to a reserve tool.

The Anthropic Ruby SDK makes that class unnecessary. Tool input does stream as `partial_json` fragments, but the accumulated message, the final message of the stream, already holds it parsed. For a stream from `client.messages.stream` created with `tools:`, `stream.accumulated_message` waits for the stream to end. Each content block whose `block.type == :tool_use` then exposes the parsed tool input as `block.input`:

```ruby
stream.accumulated_message.content.each do |block|
  puts block.input if block.type == :tool_use
end
```

The kiosk can pass `block.input` to its reservation code and keep the fragments, if at all, only for showing progress on screen.